# Choosing Between Claude Platform on AWS and Amazon Bedrock

Teams that work on AWS have two routes to Claude models, and both exist side by side. Claude Platform on AWS does not replace Amazon Bedrock. The choice turns on what the project needs.

**Pick Claude Platform on AWS when the project needs AWS-native IAM and billing together with full Anthropic API parity.** In this offering Anthropic operates the service and delivers it over AWS infrastructure. Calls are signed with SigV4, permissions are governed by AWS IAM, and the bill comes through AWS Marketplace. New API capabilities track the first-party Claude API on the same day, with exceptions for certain features.

**Pick Amazon Bedrock when the project needs Bedrock's own ecosystem.** Here the partner, AWS, runs the service. A team that takes this route should plan for release schedules that vary, for a subset of the features, and for model IDs that carry an `anthropic.` prefix.

Two cases show how the rule applies:

- A team has built against the first-party Claude API and now wants access governed by its AWS IAM setup and usage paid through AWS Marketplace, while keeping the API surface that it already uses. Claude Platform on AWS fits.
- A team's application is organized around Amazon Bedrock's ecosystem and needs Claude to sit inside it. Bedrock fits, provided the features that the application depends on fall within Bedrock's subset.

One question settles most borderline cases: is the requirement "AWS access control and billing with Anthropic's API" or "Bedrock itself"? The first points to Claude Platform on AWS and the second to Bedrock.